A software architect at a regional bank is asked to write down the company's standard design for AI agents, one that will stay correct for years. He has watched the recommended approach shift before and doubts that any diagram will last.

Anthropic's October 22, 2026 article "Building agents: When to fold subagents into your main agent loop" shares that doubt. It argues that as models evolve, the understanding of how best to use them evolves too, and so does guidance on best practice. For that reason it treats any one architecture as less important than the principle behind it: "measure, change one thing at a time, and keep what holds up." The architect could therefore standardize the method instead of the diagram, with a shared end-to-end eval as the measure, single changes tested against it, and each change kept only if the results support it.